**Q: We run agent teams in Claude Code with several `TaskCompleted` hooks. Sometimes I want a teammate to stop and sit idle without its task being closed, even if another hook says block. Possible?**

It is, at the end of the teammate's turn. Have a `TaskCompleted` hook return:

```json
{"continue": false, "stopReason": "Waiting for review"}
```

The teammate goes idle with the task still in progress, even if another of your `TaskCompleted` hooks blocks. The `stopReason` text appears in the teammate's transcript.

This works for only one of the event's two triggers. `TaskCompleted` fires when a teammate finishes its turn with in-progress tasks, and also when an agent marks a task completed through the `TaskUpdate` tool. On a `TaskUpdate` call, Claude Code ignores `continue: false`.